Sharing a deal document through a secure link calls for a way to create the link, look it up and remove it. From Claude, the matching tools are `create_link`, `get_link` and `delete_link`. They come with Papermark, a plugin in the Claude marketplace whose listing describes share links that can have expiration dates, NDAs and dynamic watermarks.